A product manager starts each morning by opening Slack, then Microsoft Teams, then Gmail, hunting for whatever arrived overnight and losing track of which messages still need an answer. Claude Academy has a use case for this called "Slack and Teams message sweep," which runs in Claude Cowork and takes about 10 minutes. Claude goes through her unread Slack DMs and mentions, her Teams activity feed and her Gmail inbox, then returns one list grouped by topic, with reply drafts for the items that need a response from her. She adds a connector for each tool Claude should use and pastes a prompt that asks for the sweep. Claude can save drafts in Slack and Gmail, while Teams replies stay in the chat.